**Where Claude apps gateway audit events go on ECS Fargate**

Audit events and operational logs from Claude apps gateway, the gateway that Claude Code developers sign in to through their identity provider, share one stream: the gateway's stderr. In the worked AWS example on ECS Fargate, which is meant to be adapted and is not a supported production deployment, that stream is sent to CloudWatch. The destination is the log group `/ecs/claude-gateway`, set up together with the cluster named `claude-gateway`:

```bash
aws ecs create-cluster --cluster-name claude-gateway
aws logs create-log-group --log-group-name /ecs/claude-gateway
```